Build settings are not uniform across projects in the official C# SDK for the Claude API. `ImplicitUsings`, for instance, is enabled in the examples and most platform packages but disabled in the `Anthropic` project, so contributors should check the project in front of them. What stays constant everywhere under `src/` is that nullable reference types are enabled and any warning fails as an error. The shared values for target frameworks, `LangVersion` and `ImplicitUsings`, before per-project overrides, come from `src/Directory.Build.props` in anthropics/anthropic-sdk-csharp.